**Testing whether a plugin, MCP server, or hook is draining resources**

High CPU or memory use in Claude Code can come from a plugin, an MCP server, or a hook. One restart tests that possibility, and lower usage afterward points to one of those three kinds of component. Identifying the specific culprit then takes a further step, debugging your configuration. The restart that performs this test is safe mode, started with `claude --safe-mode`.